**Curious how this works under the hood: to reuse my prompt, doesn't Anthropic have to keep the text of it?**

Prompt caching on the Claude API holds KV (key-value) cache representations and cryptographic hashes of the cached content. Both live in memory only and are not stored at rest. The feature is ZDR (zero data retention) eligible in both of its forms, automatic caching and explicit cache breakpoints, with restrictions that apply to Covered Models. Anthropic does not store the raw text of your prompts or Claude's responses, apart from these exceptions: when a model's own data retention requirements apply, or where storage is needed to comply with law or combat misuse.